**CMEK is permanent once applied**

CMEK, the customer-managed encryption key feature for Claude, has an irreversible step. On Claude Platform that step is attaching the key to a workspace, and on Claude Enterprise it is adding the key to the organization. Afterward the key can be neither removed nor replaced. Deleting it has a lasting effect too, because Anthropic can't recover the data that a deleted key protects.